Requests to Claude Models on Google Cloud (Anthropic managed) name the workspace in the URL, and an `anthropic-workspace-id` header must not be attached. The `ant` CLI adds that header if `--workspace-id` or `ANTHROPIC_WORKSPACE_ID` supplies a value, so both are left unset. To choose a workspace for this offering from the CLI, use the environment variable `ANTHROPIC_GOOGLE_CLOUD_WORKSPACE_ID` or the flag `--google-cloud-workspace-id`.